**Decision guide: the optional cookie categories on Anthropic websites**

Two of Anthropic's three cookie categories are not necessary to deliver its Services. Knowing what each does helps when making a privacy choice.

**If your question is about measurement,** look at analytics cookies. They enhance the performance of the Services, for instance by analyzing site traffic or performance or by showing how you interact with the website or Services. Anthropic's own are `ajs_anonymous_id` and `ajs_user_id`, first-party cookies lasting 1 year. Google Analytics contributes various cookies. LinkedIn contributes four: `li_giant` (7 days) and `oribi_cookie_test` (session) for conversion tracking analytics, and `oribili_user_guid` (1 year) and `ln_or` (1 day) for analytics.

**If your question is about promotion,** look at marketing cookies. They help market the Services to people whom Anthropic, its service providers and its business partners think may be interested. Aggregated reporting is another use, as is telling Anthropic when marketing content has been shown to you.

**Where to act.** Three controls govern how and when your personal data is shared or used:

- On the main website, anthropic.com, use the footer and click "Terms and policies > Privacy choices".
- On claude.ai, use the privacy choices item in the overflow menu.
- In your browser, enable global privacy controls.

**The exception.** The third category, necessary cookies, provides basic functionality such as authentication and security, and cannot be refused.